The reliable knowledge cutoff of Claude Opus 4.5 is May 2025. This term refers to the date through which a model's knowledge is most extensive and reliable. Claude Opus 4.5 also has a separate training data cutoff, August 2025, which falls three months later. Both dates come before the model's release on November 24, 2025.